**Computer action config objects in the Claude API (beta Messages)**

`BetaComputerHoldKeyConfig`, `BetaComputerKeyConfig`, `BetaComputerLeftClickConfig` and `BetaComputerLeftClickDragConfig` are objects defined in the Claude API's beta Messages reference. Each holds the config overrides for one action of the computer toolset, the group of mouse and keyboard actions marked `toolset_name: "computer"`. They are among the per-action config types and pair with actions as follows:

```
BetaComputerHoldKeyConfig        hold_key
BetaComputerKeyConfig            key
BetaComputerLeftClickConfig      left_click
BetaComputerLeftClickDragConfig  left_click_drag
```